Four kinds of weak question are worth catching before a customer interview: those that lead the respondent, face the future, are too broad, or invite a socially desirable answer in place of an honest one. To find them, a founder writes the questions by hand and only then gives the draft to Claude for an audit. A second request asks Claude for a follow-up probe at the two or three points where an interviewee is most likely to deflect. The exercise comes from Anthropic's Founder's Playbook, in its Idea stage chapter.